Omar builds a writing assistant for a language school, and replies from Claude appear on screen as they stream in. His error log shows two kinds of breakdown. Sometimes a reply starts fine and then an error arrives partway through; at other times the connection itself fails. He wants to tell them apart.

The Anthropic C# SDK gives each its own type. `AnthropicSseException` is an `error` event arriving inside an otherwise successful stream. It falls under `AnthropicServiceException`, the type for errors that the service reported. `AnthropicIOException` is a transport failure that wraps the underlying `HttpRequestException`, and the client counts it as retryable. Omar can therefore catch `AnthropicSseException` for errors the service sends mid-stream and `AnthropicIOException` for transport trouble. Both derive from `AnthropicException`, so a final general clause would catch either.